A final result is the `tool_result` block that ends a tool call in the Messages API's async tools feature. It's defined by exclusion: any `tool_result` that doesn't have `status: "running"` is final, such as this one with no `status` field:

```json
{ "type": "tool_result", "tool_use_id": "toolu_01", "content": "227 passed, 1 failed: test_login" }
```

Its counterpart, the running result, has `status: "running"` and leaves the call open. Running results are accepted for custom tools that the request defines, on Claude Opus 4.8 and newer models.